After an update, an administrator at a design agency hears that Claude now opens websites in some sessions without checking first. He would like staff to be asked about every site again.

In Claude Desktop on third-party (3P) 19.28495.1 or later, the built-in browser skips the question for most sites in **Auto mode** and bypass permissions mode, in tasks and in Code sessions on the device. To keep the question for every site, he sets two keys in the managed configuration:

* `autoModeEnabled` to `false`
* `disableBypassPermissionsMode` to `true`

This has a cost. With `autoModeEnabled` at `false`, the safety classifier, which reviews actions such as clicks and typing and can block them, no longer reviews Claude's actions on a site. If he only wants to limit the sites that Claude opens without a question, he can restrict which sites Claude can open instead.